Data retention decides whether a Claude workspace has a setting for customer-managed encryption keys (CMEK). A workspace that retains data has it, and one that doesn't retain data goes without it. So when the setting can't be found on a workspace, check the retention choice and select **Standard data retention** before looking again. The setting in question is labeled **Encryption key**.